**Opting out of the January 2027 MCP skills default**

A Team or Enterprise organization that wants skills from Model Context Protocol (MCP) servers to remain off in Claude Code has two changes to finish ahead of January 21, 2027, when the default flips for members using `/login`. Plugin servers and other non-connector servers are handled in a managed settings source the organization already uses, by setting `disableDirectMcpSkills` to `true`. Connectors are handled by an Owner in **Organization settings > Connectors**, who chooses **Keep disabled** for **Skills over MCP**. An Owner who can't find that button can expect connector skills to be unchanged on that date.